**Can I try turning off Anthropic Human Review on one workspace and roll everything back later?**

Not everything rolls back. An Organization Admin gains the ability to turn off Anthropic Human Review once the terms for Enterprise Frontier Safeguards (EFS, in beta) are accepted. On Claude Models on Google Cloud (Anthropic managed), doing so for a workspace also activates Access Transparency for that workspace. Access Transparency is the feature that records when Anthropic personnel access the data it covers, and after it's on you can't switch it off. The effect is limited to the workspace where you made the change, so pick that workspace deliberately before an admin touches the setting.